A backend developer has just compiled one new policy sentence into rules and is about to paste the JSON into his live rule file by hand. He wants a safer way to combine old and new, and proof that the result still holds together.

The Python notebook in the Claude Cookbook guide "Content policy enforcement with Claude" builds a new document for this. Here `active` is the current ruleset and `addition` is the output of `compile_single_rule`. Derived fields are the model-judged fields that some rules depend on.

```python
active_v2 = {
    "derived_fields": {**active["derived_fields"], **addition["derived_fields"]},
    "rules": active["rules"] + addition["rules"],
    "uncompilable": active.get("uncompilable", []),
}
assert not validate_document(active_v2, schema, context_schema)
```

The two sets of derived fields are merged, the rule lists are concatenated, and `uncompilable` is carried over. `validate_document` reports errors such as unknown fields or values outside an enum, so the assertion passes only when the merged version is clean.